Adding the egress gateway (`cma-egress`, a proxy for sandbox internet traffic) to self-hosted Claude Managed Agents on Kubernetes assumes a deployment that already exists. You need OpenSSL 3.0 or later and a shell at the top of the installed release's archive. Automated sync in Argo CD or a similar tool could revert edits and bring stopped components back, so it stays off until everything is running again and the tool's source agrees with the deployment. From the earlier deployment you carry over two values files, `cma-server-values.yaml` and `cma-values.yaml`, plus the variables `REGISTRY`, `TAG`, and `PLATFORM`.